Machine shops use a parts-quoting tool that makes many Claude calls once a buyer clicks "Generate quote." Twice now, a quote has died halfway because the shop had disconnected its billing days before, unnoticed.

With Linked billing (in Claude Platform OAuth, a beta that can change and might not suit production), Anthropic doesn't announce a customer's unlink, but the tool can look before a request is refused. It has two proactive options, both using `GET /v1/user_profiles/{id}`:

- **Before billing:** check the link when the customer starts something that bills them, here the click on "Generate quote."
- **On a schedule:** check every customer, and keep the tool's view of who is linked up to date.

Frequency is a trade-off: checking more often reveals an unlink sooner and costs more requests.